**Cloud sandbox or local session**

A review that runs entirely in a cloud sandbox uses no local resources and leaves your terminal free. In Claude Code, that is ultrareview, a research preview feature that needs claude.ai authentication and is started with `/code-review ultra`. A review that happens locally in your own session comes from plain `/code-review`. The ultra command falls back to a local review on Amazon Bedrock, Google Cloud's Agent Platform, and Microsoft Foundry, and for Team or Enterprise users on versions before v2.1.321.